Passing a graded exercise on a new scenario is what earns an engineer Anthropic's Claude Resident Engineer badge. That grading falls on day four, after three in-person days in which participants build a Claude system for a simulated enterprise, covering the first customer request, security review and handover. These four days form the intensive, the stage that opens the Frontier Deployed Engineer Residency.